Interest Groups and Working Groups are the two structures around which Model Context Protocol (MCP) collaboration and contributions are organized. Interest Groups identify and articulate problems that MCP should address, and they do so through open discussions. Working Groups develop concrete solutions by producing deliverables, such as implementations or Specification Enhancement Proposals (SEPs), the format in which changes to the MCP specification are proposed.